Creating the profile and requesting approval both fall to you in two cases on the Claude Platform path where one user profile covers a whole application for Enterprise Frontier Safeguards (EFS). Assuming that nothing is approved for the application yet, the cases are EFS enabled by way of the Admin API, and a Claude Console setup in which no question about end users came up. What you create in those cases is an `application` user profile, and EFS approval is requested for it afterward.